Traditional software composition analysis cannot cover the whole attack surface of an ecosystem that assembles its capabilities at runtime, as agentic ecosystems often do when they dynamically load external tools and agent personas. Static software supply chains do not work this way. Unpatched upstream components are a further concern, since frontier models are said to be very effective at spotting the signatures of known vulnerabilities that have already been patched. Both claims come from the discussion of supply chain and dependency risks in Anthropic's "Zero Trust for AI Agents" guide.